**Q: I installed the MCP tunnel Helm chart. Can only Managed Agents reach my servers, or can plain API calls use them too?**

Both can. MCP tunnels on Claude Platform are in research preview. After you deploy the tunnel stack with the Anthropic Helm chart, an upstream MCP server (one your cluster reaches through the tunnel) can be attached to a Managed Agent or to a Messages API request. Either way the address is `https://<route>.<your-tunnel-domain>/<path>`, where `<route>` is a key from `gateway.config.routes` and `<path>` is whatever your server serves at. A route named `echo` serving at `/mcp` becomes `https://echo.<your-tunnel-domain>/mcp`. Using that URL in a Managed Agent session or a Messages API request also verifies the deployment end to end from Anthropic's side.